**Explaining the same setup every three months**

Hannah compiles customer feedback for a hotel booking platform once a quarter. Each time she starts over with Claude, she hunts down the files again and retypes her instructions from a note she keeps on her desktop.

Because the task recurs, a project in Claude Cowork fits. Hannah first gathers her files (survey exports, the support ticket CSV, sales call snippets, interview transcripts) in one folder on her machine and points Claude at it as the working folder, the place Claude reads from and writes results back to. Then she creates a project from that folder. The project keeps her sources, instructions and memory attached, so the quarterly Voice of Customer brief, her one-page summary of feedback themes for roadmap review, starts from the setup she already built.